**Q: Claude API: any way to get tool call arguments streamed without the buffering?**

The feature for this is fine-grained tool streaming. It lets Claude stream tool use parameters, meaning the arguments it passes to a tool, without buffering them and without JSON validation. Because the validation step is skipped, your code shouldn't assume the streamed parameters have been checked as valid JSON.

Fine-grained tool streaming launched in beta on June 11, 2025. At launch, developers turned it on by sending this beta header value with the request:

```
fine-grained-tool-streaming-2025-05-14
```

The date inside the header value is 2025-05-14, which differs from the June 11 launch date, so copy the string exactly.